Anthropic's page for the webinar "Claude Code for State and Local Governments" describes two pressures that fall on the same agency teams. One concerns legacy systems: "Every mandated rule change is a risk because nobody's sure what else it touches." The other concerns new digital services, such as online applications, status portals and public dashboards. According to the page, the teams are responsible for delivering these as well, but the services sit in the backlog while the legacy estate absorbs every available hour.